**`MaxContentTokens`, `maxContentTokens` and related SDK names**

`max_content_tokens` and the other web tool fields of Claude Managed Agents (beta header `managed-agents-2026-04-01`) change case by SDK language. Java and PHP write them in camelCase, while C# and Go write them in PascalCase.

| Field | Java, PHP | C#, Go |
| --- | --- | --- |
| `allowed_domains` | `allowedDomains` | `AllowedDomains` |
| `blocked_domains` | `blockedDomains` | `BlockedDomains` |
| `allowed_hosts` | `allowedHosts` | `AllowedHosts` |
| `user_location` | `userLocation` | `UserLocation` |
| `max_content_tokens` | `maxContentTokens` | `MaxContentTokens` |

C# and Go also spell `configs` as `Configs`.